An independent developer has noticed that he can now get working code written quickly, yet his side projects still stall. He finishes features and then wonders whether they were worth making. He wants to know whether other builders hit the same wall, and where they found the real difficulty.

The description of the Code with Claude London session "When code is a commodity, what actually matters in product development" addresses his question. The session draws on three real builds: a SaaS product made in 10 days, a multi-city community on MCP integrations, and an enterprise advisory pipeline. According to the description, code was the easy part of those builds. The hard part, it says, was product judgment, context engineering, and knowing what to build. Knowing what to build, one of the three difficulties the description lists, is the problem he keeps running into.